**Q: My PreToolUse script in Claude Code exits with 1 when it spots a bad command. I see the error, yet the command still runs. Why?**

Exit code 1 doesn't block anything. For a `PreToolUse` hook, which Claude Code runs before a tool call, the exit code is read like this:

- **0**: the tool call proceeds normally.
- **2**: the action is blocked, and whatever the hook wrote to stderr is fed back to Claude.
- **Anything else**: a non-blocking error that you see but that stops nothing.

Your script lands in the third case. Change it to exit with 2, and write the reason to stderr. Claude receives that message as feedback, learns why the action was blocked, and can adjust its approach.